**Timeline of a session in the Zoom Video SDK UI Toolkit**

According to the ui-toolkit skill in the partner-built Zoom plugin (Anthropic's knowledge-work-plugins repository), the UI Toolkit is a wrapper around Zoom's Video SDK, and its session lifecycle runs Join → Active → Leave/Close → Destroy. The stages below show the methods and event listeners that belong to each point.

**Before joining.** The app prepares a session configuration. Three fields are required: `videoSDKJWT` (a JSON Web Token, which the skill says must be generated on the server), `sessionName` and `userName`. The fields `sessionPasscode` and `sessionIdleTimeoutMins` are optional, and further settings cover debug mode, the web endpoint and language.

**Join.** Calling `joinSession()` starts the video session. The `onSessionJoined()` listener reports that the session was joined successfully.

**Active.** A change of view mode is reported by `onViewTypeChange()`. The general-purpose `on()` method subscribes to Video SDK events, and `off()` unsubscribes from events.

**Leave/Close.** Two exits exist. `leaveSession()` leaves without destroying the UI, whereas `closeSession()` ends the session and removes the UI. The `onSessionClosed()` listener signals that the session ended.

**Destroy.** Finally, `destroy()` cleans up the UI Toolkit instance, and `onSessionDestroyed()` reports that the UI Toolkit was destroyed.

The skill's minimal example ties the last two stages together by destroying the instance once the session closes:

```javascript
uitoolkit.joinSession(document.getElementById("container"), config);
uitoolkit.onSessionJoined(() => console.log("Joined"));
uitoolkit.onSessionClosed(() => uitoolkit.destroy());
```